What does a team give up to get coding tasks done faster when Claude Fable 5.1 delegates to subagents? Quality remains similar, and so do the tokens used and the cost, while the average completion time falls. The change that produces this result is allowing the lead agent, the model that hands out the work, to continue with its own tasks rather than stopping for every subagent. The finding is stated for coding tasks, and not every run gets faster, since the model still often waits.